**Runbook: maintenance window for a larger event read limit (self-hosted Claude Managed Agents, Docker Compose)**

**Purpose.** The event read limit, `limits.max_event_read_bytes` (`CMA_LIMITS__MAX_EVENT_READ_BYTES`), caps how many bytes of one thread's events the server reads into memory. A turn that reads a larger thread ends its session permanently. At the default of `0`, the limit follows the container's memory limit. The `cma-server` container starts with no memory limit, which yields 512 MiB.

**Pick a target.** A memory limit of 6 GiB produces a 1 GiB read limit, and 10 GiB produces 2 GiB. Change the memory rather than the setting, because raising the setting by itself can make the server run out of memory. Any custom value for the setting should be 1 MiB or larger.

**Before the window**

1. Edit `docker-compose.yml` so that the `cma-server` service has a memory limit of 6 GiB or more.
2. Find the `COMPOSE_FILE` value or the `-f` options that started the stack, because the command must use the same ones.

**During the window**

3. Hold until sessions are idle and their sandboxes have stopped. Moving earlier interrupts sessions or loses unsaved memories.
4. Open a terminal in which no `ANTHROPIC_`, `CMA_`, `SSL_CERT_` or proxy variables are set.
5. Recreate the container:

   ```bash
   docker compose up -d --force-recreate cma-server
   ```

**Verify**

6. Run `docker compose ps cma-server` and look for `healthy`.
7. Read the `event read limit` line in the startup log, which shows the value now in effect.